# Decision guide: members keep having to reconnect Microsoft 365 in Claude

A connection made through Claude's Microsoft 365 connector normally expires on a 90-day basis. When members with work or school accounts are prompted to reconnect on a steady cycle that is much shorter than that, the likely source is a sign-in frequency policy in Microsoft Entra Conditional Access. The error code AADSTS70043 identifies this kind of policy. A different code, AADSTS53003, means a policy set to block access, and the exclusion below fits it only when that policy is based on location.

An admin has two choices for a sign-in frequency policy.

**Choice A: exclude Anthropic's IP ranges from the policy.** This is the recommended fix when the goal is to stop the block. The exclusion is broad: it lifts the policy for every request arriving from Anthropic's addresses, meaning all Microsoft 365 connector activity for all members. The connector's background requests are no longer subject to the frequency rule, so each connection remains signed in until 90 days of inactivity end it.

**Choice B: leave the policy as it is.** Pick this when you want members to go on reconnecting periodically. Members who get the prompt can sign out of Microsoft in their browser, or open a private browsing window, before they reconnect.

| You want | Choose |
|---|---|
| Connections that last until 90 days of inactivity | A |
| Regular reconnects to continue | B |
| Evidence before changing anything | Clone the policy in report-only mode, then decide |

The report-only clone lets you check what the exclusion would do before you edit the live policy.